Sana, a freelance developer, is setting up a client's plugin marketplace so that outside plugins get refreshed daily, with a manual trigger as well. She is tempted to point the workflow at the latest version of the tool.

The README of `bump-plugin-shas`, a GitHub Action in anthropics/claude-plugins-community that refreshes pinned plugin commits, says to always pin to a commit SHA, never `@main`. The action is called after `actions/checkout@v4`. Its example workflow runs on the cron schedule `'23 7 * * *'` and adds `workflow_dispatch` for manual runs:

```yaml
name: Bump Plugin SHAs
on:
  schedule:
    - cron: '23 7 * * *'
  workflow_dispatch:

permissions:
  contents: write
  pull-requests: write

jobs:
  bump:
    runs-on: ubuntu-latest
    steps:
      - uses: actions/checkout@v4
      - uses: anthropics/claude-plugins-community/.github/actions/bump-plugin-shas@<PINNED-SHA>
```

Sana replaces `<PINNED-SHA>` with a specific commit SHA of that repository before she commits the file.